A publisher's fact-checking agents query an archive tool, each under its own identity. After the team restores its server from a backup, the agents are still sending calls to the archive, so the team assumes that access is unchanged.

That assumption is unsafe on self-hosted Claude Managed Agents. The per-agent identity comes from a `wag` credential in a vault, part of workload authorization grants (beta), which have the server fetch an OAuth access token for each agent. A restore can remove a `wag` credential. Sessions then call the MCP server that it covered using another credential, or with no credential at all.

The preparation is to save the API's record of every active `wag` credential before rolling back. On a release with grants, the team afterward sets `agent_identity.wag` and replaces each credential that is missing or changed.